**Limits of trace export in Claude Desktop on 3P**

Two limits apply when Claude Desktop on third-party (3P) exports traces to an OpenTelemetry collector. First, the feature is built on the session-tracing beta in Claude Code, which means span structure isn't final and may change during the beta. Second, trace context is present on traces and events but absent from metrics, so a metric can't be matched to a trace that way. To connect a metric with the session that produced it, use the `session.id` attribute.